Before changing any configuration after a confusing retry, read what Claude sent back. Two questions can be answered from the response alone when client-side fallback (beta SDK middleware on Claude Platform that resends refused requests to listed models) is in use. For "which models handled this request?", look at the `fallback` blocks and at `model`. For "was the fallback credit applied?", take a response that was not streamed and read `usage.fallback_credit`.